**Send first or stream first? Ordering calls for a Managed Agents session**

Sending a `user.message` before any stream is open leaves a gap: whatever the Claude Managed Agents session emits before the connection exists is not delivered on that stream. Placing `events.send` inside the `with` block of `events.stream`, ahead of the `for` loop, closes the gap in Python.

```python
message = {
    "type": "user.message",
    "content": [{"type": "text", "text": "Summarize the failing tests"}],
}

with client.beta.sessions.events.stream(session_id=session.id) as stream:
    client.beta.sessions.events.send(session_id=session.id, events=[message])
    for event in stream:
        print(event.type)
```

This ordering is called the stream-first pattern.